Suppose your Microsoft Foundry deployment of `claude-opus-5-6` is called `team-a-opus`. A request to Foundry names a deployment, and a self-hosted Claude Managed Agents server sends the model ID as that name, so the two don't match. The fix is to map the Claude API ID to your account's ID with `model_id_overrides`:

```yaml
inference:
  provider: foundry
  foundry:
    resource: my-resource
  model_id_overrides:
    claude-opus-5-6: team-a-opus
```

Don't use the mapping to swap in a different model. Requests are constructed for the model in the agent's definition, so `team-a-opus` has to be a deployment of `claude-opus-5-6`.